When an Etsy seller wants to know what to ship today, or which orders are late, open or pending, the Order Management for Etsy plugin for Claude has a skill for the question. It lists open orders still waiting for shipment, ranked so the most urgent come first, along with their ship-by dates and personalization. This skill is orders-to-ship.